If a script can already read the Activity Feed of Anthropic's Compliance API, its key and scope are sufficient for fetching signed, verifiable records of Access Transparency events too. Those records live in the transparency log, which Anthropic maintains for an organization after Access Transparency (offered to eligible customers) is enabled. One caution applies to any integration built today: the transparency log is still in beta, and during that period endpoint paths and response formats are subject to change.